**Glossary: fetching Claude Platform documentation from a coding session**

**Claude Platform docs MCP server.** A server that supplies a session with tools for reading the current documentation on platform.claude.com. It is the recommended way to fetch those docs.

**`search_docs` and `get_doc`.** The two tools of that server to use whenever they are available in the session.

**`get_navigation` and `get_api_endpoint`.** Two further tools that the same server provides, which brings its total to four.

**Server name.** The part of a tool's identity that decides whether the tool belongs to the Claude Platform docs MCP server. The name has to contain `claude-platform`. The tool name proves nothing alone, because a `search_docs` tool offered by any other server is not one of this server's tools.

**Full tool name (Claude Code).** A string that starts with `mcp__` and continues with the server name, for example `mcp__claude-platform-docs__search_docs`.

**Fallback fetch.** Reading the docs with `curl` or a web fetch tool. Two conditions call for it: the server's tools are not available, or a call to one of them fails. Attempt the fetch instead of assuming that it is blocked.

**`.md` URL.** A docs address that ends in `.md` and returns Markdown. This command retrieves one such page:

```bash
curl https://platform.claude.com/docs/en/build-with-claude/overview.md
```

**Features Overview.** The page that the command above fetches. It lists the Claude Platform features, says what each one is for, and shows where each is available. A developer who has a need but no feature name yet, or who has a feature in mind and wants to confirm its availability, begins on this page.